An engineer without the Owner role on claude.ai can still bring up the host side of a Claude Code self-hosted environment, the Team and Enterprise public beta that runs cloud sessions on an organization's own infrastructure. Someone who is an Owner creates the environment and hands over the environment secret. From there, the terminal work and starting the runner process need no role at all. To follow progress without the admin UI, the engineer reads the log lines printed by the runner, which report the same status.